Group evaluation is how the Claude Messages API checks the placement of `system` messages that sit next to each other in `messages`. The run counts as one unit. When even one member carries content (`text`, `tool_addition` or `tool_removal` blocks), the whole run must directly follow a `user` turn or an `assistant` turn ending in a server tool result, precede an `assistant` turn or end the array, and stay out from between a `tool_use` and its `tool_result`. Otherwise the request returns a 400 error. Mid-conversation system messages work on select models.